# Line by line: deleting a plugin with the Python SDK

Three statements permanently remove a plugin through the Claude Enterprise Plugins API.

```python
client = anthropic.Anthropic()

deleted_plugin = client.organization.plugins.delete("plugin_01Hq3vX8kZcN2mB7pR4tY9wL")

print(f"plugin_id: {deleted_plugin.plugin_id}")
```

**The client** must use an Enterprise Admin API key with the `write:plugins` scope.

**The `delete` call** sends `DELETE /v1/organizations/plugins/{plugin_id}`. Its argument is a plugin ID, and there is no variant that deletes one version. It succeeds for any plugin in a `manual` marketplace. For a plugin whose marketplace is synchronized from Git it returns `400`, and the remedy lies elsewhere: remove the plugin from the repository, or remove the marketplace in claude.ai.

**The `print` statement** reads `plugin_id` from this response, where `id` repeats the same value:

```json
{
  "type": "plugin_deleted",
  "plugin_id": "plugin_01Hq3vX8kZcN2mB7pR4tY9wL",
  "id": "plugin_01Hq3vX8kZcN2mB7pR4tY9wL"
}
```

By the time that line runs, the plugin, each version it held and their files are absent from every read, and members are no longer served it. The effect equals an administrator's delete in claude.ai and cannot be reversed.

What else goes depends on the owner. An organization-owned plugin takes its installation settings with it, which are the settings that determine who can use it. A member-owned plugin loses its shares and disappears for its owner too, and the call works even after that member has left the organization. Deleting is also the only way this API can withhold a member-owned plugin, and it is open only when the plugin's marketplace is `manual`.